At a regional bank, the new Claude Enterprise Owner, Colette, has been managing cost by emailing reminders to "go easy on Claude." She wants the support staff capped at one amount and the research staff at another, and she also wants routine tasks to consume fewer tokens.

Claude Enterprise gives admins two kinds of controls, and her two goals map onto them. Spend limits set how much can be spent and by whom, and they can be set by group, so support and research can have different amounts. Model settings shape how many tokens a task uses along the way, and they can be set by custom role. They include the default model, model access and effort level. Colette therefore uses groups for the caps and custom roles for the model settings. Changing spend controls takes the Owner or Primary Owner role.